A team lead at a logistics startup is writing a one-page guide for new hires who use Claude Code. Everyone works differently, and he wants four stages that each have a clear purpose.

Claude Code's Explore, Plan, Code, and Commit workflow supplies those stages:

- **Explore** gives Claude the relevant context it needs for the project.
- **Plan** creates a plan of action, which Claude uses to measure success.
- **Code** is the back and forth between the developer and Claude before they settle on the final outcome.
- **Commit** is where the developer reviews and pushes the code, so that work on the next feature can start.

A new hire adding parcel tracking would let Claude learn the shipping code, agree on a plan, iterate on the implementation, and then review and push before picking up the next ticket.